**`memoryStores.update` and memory version redaction**

Among the routes that `memoryStores.update` authorizes on Claude Models on Google Cloud (Anthropic managed) is the one that redacts a version from a memory store's version history:

```
POST /v1/memory_stores/{memory_store_id}/memory_versions/{memory_version_id}/redact
```

This Google Cloud IAM permission ships in two of the three predefined roles, `roles/claude.user` and `roles/claude.admin`. It is absent from `roles/claude.viewer`, so a caller holding only the Viewer role receives an HTTP 403 error on the redact route.